**One code exchange handler, customers in two states**

Your handler for the code exchange serves both first-time customers and customers whose user profile is already connected to their Claude organization. For the second group, it can't assume the result of a first link. Compare the scopes on the existing connection with the scopes just approved, such as `billing:attribution` or `billing:attribution offline_access`, because that pairing determines what the exchange does. Claude Platform's Linked billing (beta) treats this situation as a customer approving again, also called a repeat approval.